`tags` (`--tags` in the `ant` CLI, `Tags` in C# and Go) is the SDK parameter that filters a Usage and Cost Analytics API report by project tag. Each key and its list of values sit under `claude_project`, spelled `claudeProject` in Java and PHP and `ClaudeProject` in C# and Go. In JSON:

```json
{"claude_project": {"cost_code": ["CC-4410"]}}
```

The SDK and CLI turn this into the URL form, so keys and values can still appear in request logs. The feature is in beta under `analytics-usage-cost-2026-08-24`.